**The `detect-breaking-changes` CI job**

`detect-breaking-changes` is a CI job described in CLAUDE.md, the contributor guide of Anthropic's anthropic-sdk-rust repository. Where CI runs it, the job checks the generated tests from a base against the contributor's branch. That base is the `breaking-change-baseline` tag when the repository has one, and `main` otherwise. With neither a tag nor `main`, the job skips. According to the guide, it misses most breaks in hand-written API, along with all changed defaults and newly rejected inputs, so contributors must call those out themselves.